# Two settings that affect where people's identifiers appear

A self-hosted Claude Managed Agents server, which you operate along with its database and sandboxes, can produce information about people in its log and in its model reply records. One setting relates to each.

## `OTEL_LOGS_EXPORTER`

Standard error is where the server writes its log. Docker, Kubernetes, or a service manager picks the log up from there when the server runs under one of them. The server has no log files, so your log pipeline decides how long lines are kept. This environment variable adds a second destination:

```bash
OTEL_LOGS_EXPORTER=otlp
```

With the value `otlp`, log lines also go to your OpenTelemetry collector. Those lines can identify people.

## `store.model_request_retention_days`

For every model reply, the server saves a record that an administrator can use to find the session and the people behind that reply. Records last 45 days by default, even when the session has been deleted. They contain no conversation content. What they hold is IDs and, with single sign-on, people's identifiers, which can be email addresses.

A value of `0` ends the record keeping. The order of work matters, because an earlier release fails to start when the setting is present:

1. Upgrade every server to the latest release.
2. Set `store.model_request_retention_days` to `0`.
3. Restart the servers.

## How the two differ

The logging variable adds a copy of the log in a system whose retention you control. The retention setting destroys data: existing records are permanently deleted from your database, usually within 2 hours of the last restart. Backups keep their copies of the records, and the server can no longer find the session behind a reply.